**Can `region` be any Google Cloud location in the `vertex` settings of self-hosted Claude Managed Agents? Also, who pays for the calls?**

Not any location. `inference.region` is mandatory under `provider: vertex`, and it accepts either `global` or a location of Google Cloud's Agent Platform that offers the models your agents use. `us-east5` is one example of a location value:

```yaml
inference:
  provider: vertex
  region: us-east5
  project_id: my-project
```

Billing follows `inference.project_id`. The server makes its calls to Claude Models on Google Cloud (Google managed) in that project, and the project is billed for them. In the sample above that is `my-project`, which also needs the `aiplatform.googleapis.com` API and your Claude models enabled.